**The `ext-auth` repository**

The `ext-auth` repository, at github.com/modelcontextprotocol/ext-auth, holds source code and reference implementations for the OAuth Client Credentials extension of the Model Context Protocol (MCP). That extension, `io.modelcontextprotocol/oauth-client-credentials`, enables machine-to-machine authentication: a client proves its identity directly to the authorization server and receives an access token without user interaction. The same repository also contains the extension's full technical specification with its normative requirements.